The tres-cost-basis skill, included in the TRES Finance plugin for Claude Code, instructs Claude to always confirm with the user before it updates the cost basis strategy. The skill's reason is that "changing strategy affects all future cost basis calculations and requires a recalculation." Once the change has gone through successfully, Claude is to ask the user whether they want to trigger a cost basis recalculation.